**Down about 38 percent in one test, up about 8 percent in another**

Anthropic ran internal evaluations on a production Claude model, and quality held steady in both while cost moved in opposite directions. A project-management agent benchmark with 75 tools needed roughly 38 percent fewer billed input tokens at the same task accuracy. τ²-bench, with airline, retail and telecom domains and just one or two sequential calls per turn, kept its scores but cost roughly 8 percent more. The variable was programmatic tool calling, the Claude API feature for calling tools from code in a code execution container (`code_execution_20260120` or later), which brings no benefit to sequential single-call workflows.